# Troubleshooting: archiving a session thread on Google Cloud (Anthropic managed)

**Situation:** a curl call to Archive Session Thread, part of the Managed Agents beta, does not come back with HTTP 200 on Google Cloud (Anthropic managed). A session thread is one execution thread within a session. Compare your command with the example request:

```bash
curl https://claude.googleapis.com/v1/projects/$ANTHROPIC_GOOGLE_CLOUD_PROJECT/locations/global/workspaces/$ANTHROPIC_GOOGLE_CLOUD_WORKSPACE_ID/invoke/v1/sessions/$SESSION_ID/threads/$THREAD_ID/archive \
    -X POST \
    -H 'Content-Length: 0' \
    -H 'anthropic-version: 2026-10-21' \
    -H 'anthropic-beta: managed-agents-2026-04-01' \
    -H "Authorization: Bearer $(gcloud auth application-default print-access-token)"
```

**Is the path prefix complete?** On `claude.googleapis.com`, the URL opens with `/v1/projects/{project}/locations/global/workspaces/{workspace_id}/invoke/`. Both the Google Cloud project and the workspace ID are path segments, so confirm that `ANTHROPIC_GOOGLE_CLOUD_PROJECT` and `ANTHROPIC_GOOGLE_CLOUD_WORKSPACE_ID` are set in your shell.

**Does the endpoint follow `invoke`?** The rest of the URL is `/v1/sessions/{session_id}/threads/{thread_id}/archive`, which means `v1` occurs twice in the full address. The session ID comes first and the thread ID second.

**Is the token a Google one?** The `Authorization` header holds a bearer token printed by `gcloud auth application-default print-access-token`. A script copied from the Claude API example would send `$ANTHROPIC_API_KEY` in that place.

**Is it a POST with nothing in the body?** The IDs belong in the URL, and the example sends no payload. It sets the method with `-X POST` and includes `Content-Length: 0`.

**Are the version and beta headers present?** The example sends `anthropic-version: 2026-10-21` together with `anthropic-beta: managed-agents-2026-04-01`.